**Giving all Claude Code subagents one shared instruction**

In a non-interactive `claude -p` run, you may want each subagent, nested ones too, to follow a rule such as citing file paths. Text supplied through `--append-subagent-system-prompt` lands at the end of their system prompts:

```bash
claude -p --append-subagent-system-prompt "Cite file paths in every answer" "query"
```

Forked subagents are left out because they take over the prompt of the conversation itself. Interactive sessions aren't covered, since the option works only alongside `-p`, and versions earlier than Claude Code v2.1.205 don't support it.